`display_name` gives a Claude API external key config a human-friendly name. It is an optional body parameter of `POST /v1/organizations/external_keys` and must be between 1 and 255 characters long. When none was set, the `ExternalKey` object in the response reports `display_name` as null.

```json
{
  "provider_config": {
    "kms_arn": "arn:aws:kms:us-east-1:111122223333:key/abcd1234-5678-90ab-cdef-000011112222",
    "type": "aws"
  },
  "display_name": "prod-us-key"
}
```